Two workloads with different access needs on the Claude API should not share the same Workload Identity Federation resources. Take a batch job and a web backend that both receive SPIFFE identities from Idira Secure Workload Access (SWA). If the batch job arrives second and requires different access, create another service account and another rule for it. The guideline behind this is one federation rule for each Anthropic service account.